`code_execution`, `tool_search`, `web_fetch` and `web_search` belong to the Claude API's server tools, the kind that runs on Anthropic's infrastructure. Their results normally reach the developer directly, with no execution to handle. One exception applies. If Claude calls the server tool in the same group of parallel tool calls as one of the developer's client tools (tools that run in the developer's application), the developer cannot count on seeing the result directly in that way.